The NCR contract is the file shared/contracts/ncr.md in the claude-for-manufacturing plugin, part of Anthropic's claude-plugins-official GitHub repository. At contract version 4, it defines the shape of a nonconformance report (NCR), the formal record that something did not meet its requirement. The `ncr-writeup` skill emits the report and the `root-cause-capa` skill consumes it. Two of the plugin's chains depend on this handoff: chain 2, which runs from inspection to CAPA (corrective and preventive action), and chain 5, which runs from a supplier escape to an alternate source.